**Turning a local folder into a Skill ID with Python**

Given a folder named `status-report-skill` that holds a `SKILL.md` file, a developer needs an ID before Claude API requests can use it as a Skill, Claude's packaged form of a procedure. With the Anthropic Python SDK, the folder's path goes to `files_from_dir` from `anthropic.lib`, and the result is uploaded under a readable display name. The method that performs the upload and returns the object carrying `skill.id` is `client.skills.create`.

```python
import anthropic
from anthropic.lib import files_from_dir

client = anthropic.Anthropic()
skill = client.skills.create(
    display_name="Status Report Generator",
    files=files_from_dir("status-report-skill"),
)
print(skill.id)  # reference this ID in future requests
```